Dividing characters by a rule-of-thumb number is how a wedding-planning app guesses the size of each request before sending it. The guess ignores the app's vendor-search and budget functions, and the team now wants to try Claude Fable 5.2.

Every Claude API request that uses `tools` also carries an automatically added system prompt that enables tool use. Anthropic's pricing table lists its token count for many models, such as 285 tokens on Claude Opus 5.6 with `tool_choice` of `auto` or `none`, but has no row for Claude Fable 5.2.

Token counting replaces the home-made guess. This Claude Platform feature estimates a request's input tokens, including its tools, and it also works for models absent from that table. The team can count the request as built for Claude Fable 5.2, then multiply by that model's base input price of $8 per million tokens.